**`ToolsetUsageError`**

`ToolsetUsageError` stops a run of the beta browser toolset in Anthropic's Python and TypeScript SDKs, and Claude reads nothing from it. The SDK raises it in four cases: a configuration error, a misuse of the SDK during a call, a call made after `close`, and any exception from the driver's state report method `_browser_state` (TypeScript: `browserState`), `ToolError` included. Neither the tool runner nor `tool_result` (TypeScript: `toolResult`) catches it, so their caller receives it.